# Design Note: Choosing a Framework for an Athlete Meal Plan Prompt

## Goal

An application sends Claude an athlete's details and needs a usable one-day meal plan every time. Consistent, high-quality output depends on giving Claude a clear framework to work within. That framework can consist of quality guidelines (qualities the output should have), process steps (steps for the model to follow), or both.

## Shared opening

The design follows the pattern in Claude Academy's Claude with Amazon Bedrock course, which begins with the task and four interpolated inputs:

```
Generate a one-day meal plan for an athlete that meets their dietary restrictions.

- Height: {prompt_inputs["height"]}
- Weight: {prompt_inputs["weight"]}
- Goal: {prompt_inputs["goal"]}
- Dietary restrictions: {prompt_inputs["restrictions"]}
```

## Option 1: close with quality guidelines

```
Guidelines:
1. Include accurate daily calorie amount
2. Show protein, fat, and carb amounts
3. Specify when to eat each meal
4. Use only foods that fit restrictions
5. List all portion sizes in grams
6. Keep budget-friendly if mentioned
```

These six lines describe the finished plan and leave the order of work to Claude.

## Option 2: close with process steps

This version tells Claude to calculate calories first, then figure out macros (protein, fat and carbs), then plan meal timing, and so on. It prescribes the order of work.

## Test data

The course evaluated both approaches against a baseline prompt without guidelines, which scored 3.92. Process steps reached 7.3, a significant improvement, while quality guidelines reached 7.86.

## Decision

Option 1 is adopted because it scored highest in that meal plan test. Option 2 also improved well on the baseline, and its steps can be added alongside the guidelines later if the application needs them.